**The 8192-character refresh token limit and multi-workspace credentials in Ruby**

A refresh token stored in a Managed Agents vault could run up to 8192 characters after Anthropic's Ruby SDK raised that limit on 2026-09-04. The release responsible was anthropic-sdk-ruby 1.69.0. It also gave usage reports breakdowns by Claude Tag category and by user. For multi-workspace credentials, it introduced a request option whose name is `workspace_id`.